A data engineer at a travel agency, Noor, has been asked to pull Microsoft Clarity numbers into a recurring report. Her first pull does not line up with what she expected, and she wonders whether time zones or size limits are to blame.

The `clarity-data-export-window-limit` skill in the Clarity Insights Skills - Automations.app plugin, listed on the Claude marketplace, handles two jobs. It reviews a Microsoft Clarity Data Export API result, provided that the result is authorized and sanitized. Alternatively, it plans a secure, bounded aggregate export contract. The issues it diagnoses include UTC rolling windows, the three-dimension limit, quotas and the row cap. Noor's time zone question relates to the UTC rolling windows, and her size question relates to the row cap and the limit on dimensions.